Anthropic is a user of Intercom's product as well as the supplier of its model: it chose Fin, Intercom's Claude-powered agent, as its own customer service AI agent. Anthropic's Intercom case study presents that choice as the strongest validation of Intercom's approach. Mike Krieger, identified there as Chief Product Officer at Anthropic, described the relationship as his "favorite kind of partnership" because it is based on "experimentation and evaluation."